Text synced from Google Drive or another connected source can reach Claude with no upload verdict from the organization's AI security server. Meeting content and files arriving from email, Discord, Microsoft Teams or Slack can as well, along with files that Claude moves from a linked computer or fetches or sends through a connector. None of these is a member's upload on claude.ai, so the Inference hooks file check (a Claude Enterprise beta) misses them or isn't always applied.